A cloud engineer's workstation carries AWS profiles for his day job. When he runs the tests of the official Ruby SDK for the Claude API, several Bedrock tests fail while looking up a region, though he changed nothing near them.

The explanation is in CLAUDE.md of anthropics/anthropic-sdk-ruby. The Bedrock/AWS unit tests read ambient AWS state, meaning the `AWS_*` environment variables and the profiles in `~/.aws`. If they fail locally on region, profile or credential lookup, the guide says to run them with `AWS_*` unset and with these two settings:

```
AWS_CONFIG_FILE=/dev/null AWS_SHARED_CREDENTIALS_FILE=/dev/null
```

These unit tests are distinct from the live tests against real cloud providers. Live tests run only when `ANTHROPIC_LIVE=1` is set, so a run without that variable leaves them out.